**Worked example: turning issue keys into footer links in Claude Code**

A developer's issue tracker CLI prints keys such as `PROJ-1234`, and she wants to open those issues from her Claude Code session with a click. The `footerLinksRegexes` setting does this by rendering clickable badges in the footer below the input box whenever a regex matches turn output. Turn output covers tool results, including file contents and fetched pages, as well as Claude's own responses.

The setting is unset by default, so no badges render until she adds it. Its scope is user or managed settings, so she edits `~/.claude/settings.json`:

```json
{
  "footerLinksRegexes": [
    {
      "type": "regex",
      "pattern": "\\b(?<key>PROJ-\\d+)\\b",
      "url": "https://issues.example.com/browse/{key}",
      "label": "{key}"
    }
  ]
}
```

The value is an array, and each object in it describes one kind of link. `type` is set to `"regex"`, `pattern` is the expression to match, `url` is a template for the link, and `label` is optional. In the pattern, `(?<key>...)` is a named capture group. Any `{name}` placeholder in `url` or `label` is filled from the capture group with that name, which is how `{key}` receives the issue key.

During the next turn, Claude runs the tracker CLI and `PROJ-1234` appears in the tool result. The pattern captures `PROJ-1234` as `key`, and a badge labeled `PROJ-1234` shows up in the footer, linking to `https://issues.example.com/browse/PROJ-1234`. The same badge would appear if the key showed up in Claude's reply instead. To link IDs from a review tool too, she adds a second object to the array.